Every Slack channel at a video streaming service is due to receive a new logging toolset for Claude, rolled out by script. The list includes the incident channel, which the company's on-call setup manages, and the developer also hopes to reuse the on-call toolset in a second channel.

Both ideas hit a limit of the Claude Tag API, which is in beta and offered only to Claude Enterprise organizations. Toolsets there are Bundles, named sets of access that attach to channels or workspaces. The API can neither attach nor detach the Bundle that belongs to an [on-call setup](https://claude.com/docs/claude-tag/admins/setup-oncall), which rules out the reuse. It also can't change attachments in a channel or workspace that the setup manages, so the logging Bundle can't be added to the incident channel this way. The rollout script should skip both cases.